**Q: Will anyone warn us before a linked third-party app burns through its monthly limit, or do its Claude requests just start failing?**

There are email alerts, though not for everyone. With linked billing, the beta Claude Console feature that bills your organization for an app's Claude usage, your organization's admins get one email when usage in the app reaches 80% of its spend limit and a second one at 100%.

Two exceptions apply. A $0 limit, which refuses every request from the app, sends no email. Some organizations also don't get these emails at all. You can check what each app has cost this month on the Linked platforms page in the Console.